A designer's export script on macOS ends by opening the finished page in a browser. Run inside the sandbox, it stops with AppleScript error `-600` ("Application isn't running").

Anthropic Sandbox Runtime (srt) causes this on purpose. Without `allowAppleEvents` (boolean, default false), commands like `open`, `osascript` and anything that opens URLs or scripts other apps via AppleScript fail with `-600` or LaunchServices errors (`-10822`, `-54`). The option allows sending Apple Events and Launch Services open requests from the macOS sandbox.

```json
"allowAppleEvents": true
```

The srt README warns that enabling it means the sandbox no longer provides code-execution isolation. A sandboxed command can launch applications via `open` with no user prompt, and they run outside the sandbox's filesystem and network restrictions. Scripting already-running apps is additionally gated by the user's per-app TCC automation consent.